A curriculum developer checking a set of three tiered worksheets sees that only the advanced version closes with a thinking question, and that the teacher's plan never refers to it.

Both details break rule R5 in the ELA reference of Anthropic's `k12-lesson-differentiation` skill. Each student material must end with one open-ended or reflective prompt, present on all three tiers, and the rule says this is not optional for any tier. Its examples are "What do you think the author's main purpose was? Use evidence from the text." and "What was the hardest part of your writing? What would you change?"

The prompt is stored as `shared.reflect_prompt` and named in each tier's **Worksheet tasks** line in the teacher plan, because a printed task that the plan never mentions is a failure. The fix is to print the closing prompt on all three worksheets and list it in all three lines.